Campaign lore for a tabletop role-playing tool runs to many pages, and its developer has typed a guessed token ceiling into a config file. The header that used to supply the number vanished when the OpenAI Python SDK client was redirected to `claude-opus-5-6`.

No guess is needed. Under OpenAI SDK compatibility, Anthropic's layer for trying the Claude API with an official OpenAI SDK, the token limit is reported in `x-ratelimit-tokens`. OpenAI's `x-ratelimit-limit-tokens` is the name that is not returned. For what is left and for the reset, `x-ratelimit-remaining-tokens` and `x-ratelimit-reset-tokens` are both fully supported and need no renaming.

```python
def token_budget(headers):  # headers: the HTTP response headers
    limit = headers["x-ratelimit-tokens"]
    left = headers["x-ratelimit-remaining-tokens"]
    reset = headers["x-ratelimit-reset-tokens"]
    return limit, left, reset
```

The layer is primarily for testing and comparing models; for most use cases it is not considered production-ready.